You approved a custom tool call, lost the connection before starting it, and reconnected. In a Claude Managed Agents session with async tools (beta, header `managed-agents-2026-04-01`), what the call needs now is to be run and given a custom tool result, without another confirmation. The history can look misleading here, since the allowed call's `evaluated_permission` still reads `ask`.